# Uploaded and Git-synchronized plugin marketplaces compared

The `anthropic_beta_plugin_marketplaces` data source of the Anthropic Terraform provider returns two kinds of plugin marketplace, told apart by each item's `source` attribute. A `manual` marketplace receives its Plugins by upload. A `github`, `gitlab` or `public_git` marketplace is synchronized from the Git repository that its owner connected, and nothing can be uploaded into it. Should a stored `source` value be one that the API does not yet name, it is returned as stored.

| Attribute | `manual` marketplace | Repository marketplace |
|---|---|---|
| `sync_status` | Always null | Null until a synchronization is first attempted, then the most recent outcome |
| `last_sync_ended_at` | Null | RFC 3339 time at which the most recent finished attempt ended, whatever its outcome; the creation time if no synchronization has run yet |
| `last_sync_read_sha` | Null | Null until an attempt first reads the repository, then the commit read by the last attempt that reached it |

The named values of `sync_status` are `success`, `in_progress`, `failed_content`, `failed_transient`, `failed_auth` and `failed_limits`, and an unnamed value comes back as stored. The commit in `last_sync_read_sha` is recorded whether or not its content was then accepted, but attempts that end `failed_auth` or `failed_transient` do not change it.

An optional argument, also called `source`, filters the list by the same values: `manual` selects uploaded marketplaces, while `github`, `gitlab` or `public_git` selects synchronized ones. A fifth available value, `directory`, means Anthropic's own catalog, which this data source never lists.